**A colleague told me Anthropic's Rust library is already past 1.0 and API-stable. True?**

Not yet. The Anthropic Rust SDK, published as the `anthropic` crate, is in beta, and minor releases before version 1.0 can include breaking changes. Budget some time to check your code whenever the minor version moves.

What you get today is a library for calling the Claude API from Rust applications. Its calls are async, so you `.await` them, and each request and each response has a Rust type. You build a `MessageCreateParams` value and get a typed message back:

```rust
let message = client.messages().create(params).await?;
println!("{}", message.text());
```

Here `client` is the SDK's `Client` and `params` is the typed request.